"The standard, progression, and common errors here reflect general best practice." is the footer placed on a teacher guide built without a Learning Commons Knowledge Graph connection. In that case Claude is instructed to rely on its own knowledge of the standard and to stay silent on what retrieval did or did not happen. Made-up Knowledge Graph citations are prohibited, as are citations of unseen research. The footer and these limits come from Step 2 of the `k12-check-for-understanding` skill in Anthropic's anthropics/k12-teacher-skills repository.